Cognitive environment building, the craft of creating a setting where humans and AI collaborate effectively, comes with three teaching strategies in Claude Academy's Teaching AI Fluency course. Instructors can design assignments that require multiple interactions with AI over time. They can share their own AI collaboration process with the class. They can also encourage students to document the evolution of their interactions.